What Claude Platform calls a sign-in connection is the record of a lasting link between an app and one user's Claude account. Once the user has signed in with Claude, the connection lets the app obtain new ID tokens without asking for another sign-in. Signing in with Claude is a Beta Service: prerelease software provided under the developer's agreement with Anthropic, such as the Commercial Terms of Service, and under the Service Specific Terms. Endpoints, parameters, and behavior can change during the beta, and the feature might not be suitable for production use.